**Three browsers later, the notes are still missing**

After his company changed its data-handling settings with Anthropic, a developer of a wedding seating planner finds that security sign-offs in claude.ai no longer prompt for an explanation, and last year's explanations are nowhere on screen. He has tried three browsers.

The browser is not the likely cause. The Security posture page records attestations, an organization's standing on each security control, and can save a written answer called the comment. Some data-handling settings, such as those of a HIPAA-ready Enterprise plan, can prevent saving comments. The page then displays no comment box and asks for no answer when someone attests.

Comments saved before those settings applied remain stored, but the page hides them. He should avoid clearing those older attestations casually, since clearing deletes a hidden comment. If he might need one, the Anthropic account team is the first contact.